Identical labels can hide different amounts of thinking. `high` sits above `medium` on every Claude model, yet Claude Fable 5.2 may think more or less at either effort level than Claude Fable 5.1 or Claude Opus 5.5 does. When migrating from one of those models, leave the old tuned setting behind and measure each level afresh against your evals. Repeating that measurement on Claude Fable 5.2 is what rerunning the effort sweep means.